A database full of 1024-dimensional `voyage-code-4` vectors, the default size for that Voyage AI model, can be cut to 256 dimensions in two steps. Keep the first 256 values of each vector, then normalize again by dividing each row by its Euclidean norm, stopping with an error if any norm is zero. In Python with NumPy, where `embd` is the list of stored vectors:

```python
import numpy as np

v = np.array(embd)[:, :256]
row_norms = np.linalg.norm(v, axis=1, keepdims=True)
if np.any(row_norms == 0):
    raise ValueError("Cannot normalize rows with a norm of zero.")
resized_embd = (v / row_norms).tolist()
```

This is truncation of Matryoshka embeddings, the coarse-to-fine vectors generated by Voyage AI models that support multiple output dimensions.